Oskar's company runs its retail and wholesale divisions as separate Claude Enterprise organizations under one parent organization. Outside email invitations are off, and he wants a wholesale analyst to see his forecast artifact. Typing her name suggests nobody.

A beta Enterprise setting covers this. An Owner can turn on "Email invitations within your parent organization," which lets users invite colleagues in the other organizations even when "Email invitations outside your organization" is off.

Oskar must type her full work address, at a domain the company has verified, because colleagues in other organizations aren't suggested. When only this setting allows invitations, the Invite option reads "Within your parent organization." Any other address is refused: "Your organization only allows inviting people with an email address at your company. Check the address, or ask your admin."